**Q: We're about to move some connector tools to "Always ask" on a Claude Enterprise custom role. Our team leans on scheduled tasks pretty heavily, though. Will those be affected?**

They can be. "Always ask" is the connector permission level that makes members confirm each tool call. Scheduled tasks in the cloud may wait for approval or finish without the tools set to that level.

Scheduled tasks that run on a member's computer behave the same way once Claude Desktop is up to date, with Claude Code routines as the exception. Before changing the role, check which scheduled tasks depend on the tools involved. The change reaches only members whose role is set to "Custom."